Getting a complete website from a description given in conversation is one of the uses offered in the Claude marketplace. Three kinds of subject are named for it: a business, a portfolio and a store. The person explains which one they have, and the promised result is a full site fitted to what they need. That claim comes from the listing for the WordPress plugin, found at claude.com/marketplace/plugins/wordpress-com.